**The beta types I've seen in the Claude Java SDK have "Beta" in the name, so the method for adding image blocks to a beta user message must too, right?**

Not this method. On the beta `MessageCreateParams.builder()`, the call is `.addUserMessageOfContentBlockParams(...)`, the same name used on the non-beta builder. Writing `addUserMessageOfBetaContentBlockParams` is the mistake to avoid.

The `Beta` prefix shows up in the list items instead. The beta builder's method takes `BetaContentBlockParam` values, so an image is passed as `BetaContentBlockParam.ofImage(BetaImageBlockParam.builder()...build())`, where the dots stand for your image settings:

```java
// image is a BetaImageBlockParam you have already built
.addUserMessageOfContentBlockParams(List.of(
    BetaContentBlockParam.ofImage(image)))
```

Check your import as well. `client.beta().messages()` uses the `MessageCreateParams` in `com.anthropic.models.beta.messages`, while `client.messages()` uses the one in `com.anthropic.models.messages`.